**The Protocol row on a server's `/mcp` page**

The **Protocol** row appears on the `/mcp` page that Claude Code shows for a connected Model Context Protocol (MCP) server. If skills are missing and the row is absent, verify that the server supports MCP revision 2026-07-28 or later, using HTTP or stdio as its transport. For a stdio server that needs more than 3 seconds to start, replace `npx` in its command with the installed program, then select **Reconnect**.